A backend engineer at a sports-highlights captioning company has written out the calls for hooking up the company's own storage: register it under a profile ID, make an encryption key, then attach the key right away. Two of those choices need to change.

Step 3 of setting up Enterprise Frontier Safeguards (EFS) for customers on Claude Platform, when done through the Admin API, uses the customer-owned storage steps with these settings:

* **Registering the bucket:** the request goes out without any user profile ID.
* **Creating and validating the key:** a customer-managed key is optional. A company that uses one creates and validates it, then stops short of the attach step.

Attaching a customer-managed key is permanent. The engineer drops the profile ID from the registration and removes the attach call from this stage of the script.